**New to Managed Agents: what's the sequence when a tool call needs something from my app?**

A Claude Managed Agents session (beta) can pause for two reasons involving tools: the agent calls a custom tool, which your system runs, or a call needs your confirmation under a permission policy. Both follow the same steps.

1. The session emits the call as `agent.custom_tool_use`, `agent.tool_use`, or `agent.mcp_tool_use`.
2. Read its `evaluated_permission` (`evaluatedPermission` in Java and PHP, `EvaluatedPermission` in C# and Go). When the value is `ask`, send a `user.tool_confirmation` event. Once a custom tool call is allowed, run the tool and send `user.custom_tool_result`.
3. The session continues after you resolve every blocking call.

A custom tool call marked `ask` therefore takes two events if you approve it: the confirmation, then the result.